**We run a shop on eno.vn. Am I right that the plugin's selling skill handles more than physical goods, and more than just posting?**

You are right on both points. The `sell-on-eno` skill, part of the Eno.vn plugin for Claude Code, lists and manages a shop's items, rentals, services or jobs on eno.vn, a marketplace in Vietnam. It creates listings that go live, and its work continues after posting. The skill fixes refusals, marks things as sold, and imports or syncs a catalogue. For checking how a shop is doing, `sell-on-eno` also reads views and leads.